**One product, customers on three clouds**

"Can we get the newest models through the cloud account we already pay for?" A developer of white-label help desk software hears this from customers on AWS, Google Cloud and Microsoft, and she fears the upgrade will reach only some of them.

Both new models arrived on all three. When Claude Opus 5.6 (`claude-opus-5-6`) and Claude Sonnet 5.6 (`claude-sonnet-5-6`) launched on December 21, 2026, each was available on the same six platforms:

- the Claude API
- Amazon Bedrock (`bedrock-runtime`)
- Claude Platform on AWS
- Claude Models on Google Cloud (Anthropic managed)
- Claude Models on Google Cloud (Google managed)
- Claude in Microsoft Foundry

One extra step applies to Claude Opus 5.6. It requires 30-day data retention unless the organization is eligible to use it with zero data retention (ZDR), so anyone on a cloud platform or ZDR should check that they meet that requirement.